Cutting 31% of the cost at about the same quality was possible on Anthropic's internal defect-search benchmark, run on Claude Managed Agents. The baseline, Claude Opus 5.5 working alone at `medium` effort, cost $200 per run for a mean F1 of 0.827. A cheaper configuration got 0.831 for $139. It also saved 41% against Claude Opus 5.5 alone at `high`, which cost $236 and scored 0.850, while giving up 1.9 points. That configuration was Claude Opus 5.5 orchestrating at `high`, with Claude Sonnet 5.5 subagents called once per corpus part.